**Measuring successful calls per second with the MCP Inspector**

To learn how many calls per second an MCP server answered successfully under load, you need a rate that leaves failures out. An MCP Inspector load test, which calls a tool repeatedly and concurrently, reports two rates in its summary. The one that includes every completed call, failures too, is `throughput`. The one restricted to calls that succeeded, and so the answer to this question, is `okThroughput`.